A pull request in a recipe-app repository adds `terraform.tfstate` with the note "so everyone has the latest copy." The same change saves each Terraform plan as a CI artifact that any contributor can download. The repository defines the app's Claude Platform resources through the Anthropic Terraform provider (`anthropics/anthropic`).

Both additions should be rejected. Never commit `.tfstate` files, which hold Terraform's state. Treat saved plans as secrets, along with any state or plan artifact that CI keeps. A saved plan records the value of every variable that isn't declared with `ephemeral = true`.

To share state properly, the team moves it to an encrypted, versioned, access-logged, access-controlled remote backend with locking, such as HCP Terraform, readable only by the pipeline that applies it. CI plan artifacts get the same handling as any other secret.